**Q: What happens with a ZDR customer's live traffic while we re-mark them for Enterprise Frontier Safeguards? Anthropic has already confirmed we can do it.**

You deal with the traffic first. Once your account team has confirmed that the customer can be marked for Enterprise Frontier Safeguards (EFS), continue in this order:

1. Move the customer's zero data retention (ZDR) requests to 30-day retention, or pause them.
2. Remove the old mark.
3. Mark the customer again.
4. Check their status.

These steps end the customer's ZDR. The new mark alone isn't the signal to switch traffic: move the customer's requests to a workspace with EFS on only after Anthropic approves the user profile.